**Shrinking the band above the prompt or reaching it by keyboard**

When the strip of mod buttons, input fields and selects above Claude Code's prompt takes up too much room, Ctrl+X Ctrl+A reduces it to a single-row hint, and the same shortcut restores it. To get to those controls from the keyboard, use Ctrl+X Tab. Focus enters the band first, visits every open pane next, and returns to the prompt after the final pane. In `keybindings.json`, the first shortcut is `abovePrompt:toggle` and the second is `abovePrompt:focus`.